# Worked example: tracking Claude spend by cost code

An engineering firm with an eligible Claude Enterprise organization wants each Claude project charged to a cost code. It uses project tags, where the tag is the reporting category and the value is the code.

**Naming.** An Owner clicks "Create tag" and enters `cost_code`. Names must be lowercase with no spaces and can't be changed later. Users will see "Cost code" in Claude, and the finance team's CSV files and API results will say `cost_code`.

**Values.** The Owner selects "Predefined values only" under Allowed values and adds a CSV file with one column headed `value`:

```csv
value
CC-1042
CC-1043
```

Entering one value per line would work too. When finance issues more codes, the Owner opens the tag on the Tags page and clicks "Add values" or "Import CSV."

**The option not taken.** "Any value" lets users enter their own codes. When such a tag is allowed on chats, a user can type a value on web and desktop. Admins can see that value, and it stays even after the tag is removed or the chat is deleted, so it shouldn't hold anything sensitive.

**Enforcement.** Setting Projects to "Required" makes users set a value on new projects.

**Tagging a project.** A lead with "Can edit" access opens her project, clicks "Add tag" under Tags, selects Cost code, and picks `CC-1042`. She can't add `CC-1043` under the same tag, because each tag holds one value per project. The project can carry up to 16 different tags, and every user in the organization can see tag names and values.